Four participants with video on is the cutoff at which a React grid example for the Zoom Video SDK for Web changes resolution. Up to and including four, it requests `VideoQuality.Video_360P`, the standard level; from five onward it drops to `VideoQuality.Video_180P`, the low-quality level. The component applying this threshold is `VideoGrid`, which appears in the video-rendering guide of the Zoom plugin for Claude.

```typescript
const quality = participants.length <= 4 
  ? VideoQuality.Video_360P 
  : VideoQuality.Video_180P;
```